**A write request returns the full set of tags**

Setting or removing tags on a project through the Claude Admin API produces a response with every tag on that project, including ones the request didn't touch. Whoever can write tags therefore learns what the project carries. For that reason, in the project tags beta, a project's tags remain visible to an Admin API key whose sole scope is `write:project_tags`.